**Narrowing a query to one member or one organization**

Suppose List organization users in the Claude Compliance API returned `user_01WxYzAbCdEfGhJkMnPqRsTu` for Priya Sharma. To see her events in the Activity Feed, pass that ID in `actor_ids[]`. Her chats and messages, or her remote sessions, are selected with `user_ids[]` instead. To restrict any of those three queries by organization, supply either the bare `uuid` or the `org_`-prefixed ID in `organization_ids[]`.